Instructions for thawing, diluting, mixing or reconstituting a trial product can sit in the protocol itself, as appropriate, or in a manual of procedures (MOP) or standard operating procedure (SOP). Device studies add whatever assembly or use instructions are relevant. This guidance, covering work done by study staff, participants or both on the study intervention and the control product, comes from Section 6.2.4, Preparation, in the NIH-FDA Phase 2 and 3 protocol template used by the clinical-trial-protocol skill in Anthropic's anthropics/healthcare GitHub repository.